**When Claude Fable 5.2 pauses, I usually just type "go" or send a thumbs-up. Good enough?**

Spell out the action you want. With Claude Fable 5.2, a reply asking the model to keep going should state precisely what it should do next, and a bare "continue," "go," or thumbs-up doesn't do that.

Suppose the model has prepared a database migration and stopped to ask whether to proceed. A better answer than "go" is:

```text
Yes, run the migration on the staging database
```

That message names both the operation and its target. Use the same habit for other approvals: say which action you are approving and what it applies to.